A founder looking for the right file to edit in a launch-your-agent build kit can follow the Claude Managed Agents architecture. Packages and networking go in `environment.json`, behind the Environment card, and correspond to the "hands", the sandboxed execution environment. Who starts each run (the founder, a cron or their app) is recorded in `LAUNCH.md` / `deployment.json`, behind the Deployment card, and corresponds to the "session". The Agent, Tools and Skills cards come from `agent.json`, which corresponds to the "brain". The skill describes this as a one-to-one mapping.